Sub-content blocks, such as citations, cannot be cached directly in Claude prompt caching; the top-level block is the one to cache. For citations, the top-level document content blocks that supply the cited material are cacheable, so caching those referenced documents lets the two features work together. Empty text blocks are another exception and cannot be cached.